**Q: The drawing has been revised since we ran the job. Does Claude for Manufacturing cite the latest revision in the NCR?**

It does not default to the latest one. The plugin's ncr-writeup skill tells Claude to cite the requirement at the revision the part was actually built to, not the current revision. When two revisions disagree, the nonconformance report (NCR) should record both and say which of them the part was made against. The skill's instruction on this is explicit: "Do not silently take the newer one." A reader of your NCR should be able to see both revisions and tell which one the shop used for the job.